# Ticket: prepare the Go gateway and the Java ledger service for Claude tracing

**Background.** OpenTelemetry tracing works with the Anthropic SDK in Python, TypeScript, C#, Go, Java, PHP, Ruby and Rust, and in all eight languages the first step is to install the SDK or bring it to the latest version. The OpenTelemetry SDK is a conditional second install, required only where the application doesn't use it already. This ticket covers dependencies for our two services.

**Task 1: Go gateway (no OpenTelemetry today).** Fetch the Anthropic SDK, noting the `/v2` segment in the module path. Then fetch the OpenTelemetry SDK and `stdouttrace`, the console exporter, which prints spans (records of traced operations).

```bash
go get github.com/anthropics/anthropic-sdk-go/v2@latest
go get go.opentelemetry.io/otel/sdk go.opentelemetry.io/otel/exporters/stdout/stdouttrace
```

**Task 2: Java ledger service (OpenTelemetry SDK already in use).** The Maven build declares `com.anthropic:anthropic-java` at an older version. Raise it to at least 3.27.0:

```xml
<dependency>
    <groupId>com.anthropic</groupId>
    <artifactId>anthropic-java</artifactId>
    <version>3.27.0</version>
</dependency>
```

No OpenTelemetry artifacts need to be added here. For reference, a Java service starting without the OpenTelemetry SDK would add `io.opentelemetry:opentelemetry-sdk` and `io.opentelemetry:opentelemetry-exporter-logging`, each at its latest version on Maven Central, in order to print spans to the console.

**Acceptance criteria.**

1. The gateway depends on the `/v2` path of the Anthropic Go SDK and on both OpenTelemetry packages above.
2. The ledger service's build file shows `anthropic-java` 3.27.0 or later.
3. The ledger service keeps its existing OpenTelemetry setup without a second installation.